**Claude Code's replies run long for my taste. If I pick the Concise style, what gets cut, and does the actual coding get sloppier?**

Concise is the built-in output style meant for when default responses are longer than you want. The opening sentence tells you what happened or gives the answer. Three things are dropped: the lead-in, the step-by-step narration, and the recap at the end. A simple question gets a reply of one to three sentences. The trimming applies to the response text only, and Claude carries out the engineering work in Claude Code just as thoroughly as it does under the Default style.